**Q: I run a small finance team and I'm trying to get a feel for the dollar savings. Did Brex publish anything on what its AI saves customers, either overall or per team?**

Anthropic's customer case study on Brex, which uses Claude in Amazon Bedrock for spend management, gives both. Across all customers, the collective saving is $56.5 million in salary costs annually. For an individual finance team, the study says that auto-generated receipts and documentation save an average of $21,500 in salary costs and 204 hours per year. Note that the per-team numbers are averages and are attributed specifically to auto-generated receipts and documentation, while the $56.5 million is the total across Brex's customers.